**Q: We merged a big refactor yesterday. My Claude project has that GitHub repo in it. Do I have to delete it and add it again to get the new code?**

There's no need to remove anything. Open the project, find the repository in the project knowledge, and select **Sync now**. That control in Claude's GitHub integration fetches the latest changes from the repository. Two moments call for it in particular: right before you begin a new analysis, and after major changes to the repository. Your refactor is the second case, so sync before asking Claude about the restructured code.